A retailer's inventory agent already runs tools on the company's machines through workers connected to Anthropic's hosted Managed Agents service. The company now has a self-hosted Claude Managed Agents server, and the engineer expects a rewrite. The same workers can serve the new server after three steps.

First, she gives the process that polls for work the three values printed by the `cma-server-admin` CLI: `ANTHROPIC_BASE_URL`, `ANTHROPIC_ENVIRONMENT_ID`, and `ANTHROPIC_ENVIRONMENT_KEY`. Second, she starts that process with `histchars=`, `HISTFILE=/dev/null`, and `INPUTRC` naming a file that turns off completion.

Third, she applies the production changes. Each session's container gets the work item's secret through `ANTHROPIC_WORK_SECRET_FILE` instead of the environment key, plus a base URL it can reach. SDK workers use the latest SDK version. She also checks each session's image for the required packages, shell settings, and the `cma-with-repositories` and `cma-with-egress` scripts.